**I just created a fresh user profile for a customer, so it can't be linked to anything. Why does Claude Platform OAuth say it's already linked?**

The conflict can be on the organization's side. In Claude Platform OAuth (beta), `user_profile_already_linked` covers two situations. In one, the customer's Claude organization is already linked to your app through a different user profile, which fits a brand-new profile like yours. In the other, the user profile is already linked to your app through a different organization.

Handle the error in two places. It can appear as the `error` query parameter on your redirect URI. The token endpoint can also return it during the code exchange, when the profile or the organization was linked another way between the person's approval and your exchange.